**Zoho Sprints (Claude marketplace connector)**

Zoho Sprints is a connector listed in the Claude marketplace on claude.com, where an "Add to Claude" link accompanies its entry. The listing calls the underlying server the Zoho Sprints MCP Server (MCP stands for Model Context Protocol) and describes it this way: "Zoho Sprints MCP Server lets AI assistants manage agile projects, sprints, and work items using natural language." The listing also names development workflows among the things that the connector enables AI assistants to manage.